**Reorganizing a crowded tool list so Claude can navigate it**

A Claude Managed Agents (beta) agent may end up with many custom tools, all executed by your code, that are hard to tell apart. Begin with tools that act on the same thing: `create_pr`, `review_pr` and `merge_pr` can become one tool whose `action` parameter picks the operation. Next, look at tools aimed at different services or resources and lead each name with its resource, giving `db_query` and `storage_read`. The first fix is consolidating related operations, and the second is namespacing.